**Q: I've run engineering teams for years, and I want to check something before I watch. Notion's use of Claude Code went across the organization, not just one team. Correct?**

Yes, that matches the description on the claude.com page for the webinar "Building with Claude Code: Inside Notion's AI development workflow". According to that page, Notion's engineering teams deployed Claude Code across their organization, and the stated purpose was to accelerate development workflows. Its wording, written in the present tense, is that the webinar explores "how Notion's engineering teams deploy Claude Code today across their organization to accelerate development workflows."

The page gives no figures for how many engineers were involved or how much faster the work became. It does list how Notion engineers use Claude Code in their daily workflows as a topic.